**Error `-600` from `open` or `osascript` in the Claude Code sandbox**

Error `-600` appears on macOS when `open`, `osascript`, or a tool that opens a URL in a browser runs in the Claude Code sandbox, because sandboxed commands can't send Apple Events by default. Permitting those events has two consequences. Commands gain the ability to start other applications outside the sandbox without asking the user, and to direct AppleScript at running apps like Terminal, gated by TCC, the per-app macOS automation-consent prompt. To permit them, set the Boolean `sandbox.allowAppleEvents` to `true` in user or managed settings.